Three organizations in a Claude for government deployment can all be funded from the same place, but a single organization can't be linked to two such places. The thing that they link to is the billing account. Every organization needs exactly one, sharing among several organizations is allowed, and Anthropic is the party that sets the accounts up.